Priya runs IT for a logistics firm and has been checking each organization's admin console by hand to see which settings apply. What is configured there can differ from what is enforced once all policies are applied. Anthropic's Compliance API has an endpoint, Get effective organization settings, that returns the enforced state. She sends a GET request with the organization's UUID in the path:

```bash
curl https://api.anthropic.com/v1/compliance/organizations/$ORGANIZATION_ID/settings \
    -H 'anthropic-version: 2026-10-21' \
    -H "Authorization: Bearer $ANTHROPIC_COMPLIANCE_API_KEY"
```

The organization has to be part of the API key's organization hierarchy. An unknown organization, or one outside that hierarchy, produces a 404, so Priya checks both the UUID and the key when she sees that status. Limits that come from a member's role are not reflected in the result.